John Albert, a business development rep at Anthropic, published an article on August 7, 2026 titled "How Anthropic's business development team uses Claude to run inbound and outbound at scale." After describing workflows such as an hourly inbox skill that drafts replies and an overnight task that researches his accounts, he summed up their combined effect. In his words, the team's skills, scheduled tasks and curated context together turn Claude into "an always-on business development partner."